# Pairing session: two engineers discuss fast mode retries

Priya and Tom were reviewing a TypeScript service that calls the Claude Messages API with `speed: "fast"`, the setting that turns on fast mode for higher output tokens per second.

**Tom:** We never wrote retry code, yet most fast mode rate limit errors vanish before our handler sees them.

**Priya:** The Anthropic SDK does that. Unless told otherwise, it retries a fast mode `429` up to two times, pausing before each attempt for the delay in the `retry-after` header.

**Tom:** Could those pauses be long?

**Priya:** Typically they're short. Fast mode rate limits replenish tokens continuously, so the request succeeds once capacity is available.

**Tom:** And if we want a different count?

**Priya:** In TypeScript it's `maxRetries`, and PHP uses the same name. Python calls it `max_retries`, Java `.maxRetries()`, C# `MaxRetries`, Go `option.WithMaxRetries()`, and Rust `.max_retries()`.

**Tom:** For the live chat I'd take a standard speed answer now over waiting.

**Priya:** Then set `maxRetries` to `0` on the first fast request so the rate limit error reaches us immediately. We catch it and send the request again without `speed: "fast"`.

**Tom:** What does that cost us?

**Priya:** Two things. Requests at different speeds don't share cached prefixes, so the fallback is a prompt cache miss. Zero retries also stops the SDK from retrying other transient failures, such as overloaded and internal server errors, which means our code has to resend after those.

**Tom:** So the chat falls back, and the report generator keeps the default and waits for fast capacity.